**Windows-MCP: tool list**

Windows-MCP, the Claude marketplace plugin that enables Claude to interact with the Windows operating system, provides 18 tools. In the order that its listing shows them, they are App, PowerShell, FileSystem, Screenshot, Snapshot, Click, Type, Scroll, Move, Shortcut, Wait, Scrape, MultiSelect, MultiEdit, Clipboard, Process, Notification and Registry. The plugin is an open-source MCP server.